# Questions about return types on `client.beta()` in the Anthropic Rust SDK

**Why does code written for `FileMetadata` or `Skill` stop matching after a switch to the beta client?**
`client.beta().files()` and `client.beta().skills()` keep the method names, parameter types and endpoints of `client.files()` and `client.skills()`, but they return types with a `Beta` prefix. `FileMetadata` becomes `BetaFileMetadata`, and `Skill` becomes `BetaSkill`.

**Does every beta method return a `Beta`-prefixed type?**
No. File `download` returns `ByteStream` on the beta and the non-beta files client alike. `client.beta().webhooks().verify_signature(payload, headers)` returns `()`, the Rust unit type.

**Which webhook methods produce an event?**
Three of the four on `client.beta().webhooks()` do:

| Method | Returns |
| --- | --- |
| `verify(payload, headers)` | `BetaWebhookEvent` |
| `unwrap(payload, headers)` | `BetaWebhookEvent` |
| `parse_unverified(payload)` | `BetaWebhookEvent` |
| `verify_signature(payload, headers)` | `()` |

Only `parse_unverified` omits the headers argument.

**Which API endpoint do the webhook methods map to?**
No endpoint is paired with any of the four. They also take `payload` and `headers` directly, where the files, skills and user profile methods take a params type such as `FileUploadParams`.

**Does every method on `client.beta().user_profiles()` return a profile?**
`create_enrollment_url` is one that does not. It takes `UserProfileCreateEnrollmentUrlParams`, sends `POST /v1/user_profiles/{user_profile_id}/enrollment_url`, and returns `BetaUserProfileEnrollmentUrl` when awaited rather than `BetaUserProfile`.